Covered Models are a group of Claude models, Claude Opus 5.6 among them, that require 30-day data retention on Claude Models on Google Cloud (Google managed). The exception is a customer who qualifies to use them with zero data retention, and the account team answers whether you qualify. For Claude Opus 5.6, turning on data sharing meets the requirement. For any other Covered Model, open its page from Google Cloud's "Anthropic's Claude on Google Cloud models" listing and follow the steps that enable it.